Anthropic's Access Transparency log (the beta transparency log on the Compliance API) makes three guarantees. First, an event's leaf fields, the fields serialized into its log entry, are byte for byte what Anthropic committed. Second, the log only grows: verification against a held checkpoint fails if a committed event is later deleted or rewritten, or if a different history is served. Third, new entries can only be appended, so no event can be inserted into history that has already been verified.